# Retrospective: Closing Out a Model-Comparison Hill-Climb

This fictional retrospective covers a `/claude-api hillclimb` run on a research assistant built with the Claude API. The loop compared two candidate models while iterating against a fixed eval.

**What nearly went wrong.** The draft report quoted a single gap between the models. Sorting failures model by model revealed a cluster that only one candidate produced: the eval harness was rejecting that model's tool-calling convention. A failure mode of that kind is a harness bug rather than a capability difference, so the final report stated the gap twice, once counting those attempts and once leaving them out.

**What helped the merge.** Each applied change carried a tag. One parameter errored on the target model, and its fix was marked `[REQUIRED]` because it repaired something broken. The prompt edits were marked `[TUNE]`, since they raised the score but were judgment calls. The product owner kept the fix and declined one of the edits.

**What was left open.** The report volunteered its remaining levers without being asked. `effort=medium` had looked promising on latency, but the prompt was never re-tuned for it. The `summarize` tool description was still vague, and the judge, the model that grades outputs, could move to `claude-sonnet-5-6`. One idea that needed a bigger change than the target allowed was listed too.

**What was committed.** The eval and flow directory were still uncommitted. The owner was offered three choices: commit the eval, commit the eval plus transcripts, or commit neither. File and size counts were recomputed first, because several rounds had accumulated. The owner took the recommended route and committed the eval, which allows a re-baseline on the next model without a rebuild.